Whenever its agent goes quiet, a language tutoring platform loops over every waiting ID and approves it, and some of those approvals come back as 400 errors. The list it reads is mixed. In Claude Managed Agents (beta), a session with nothing else to do and a call still waiting emits `session.status_idle`, with `stop_reason.type` equal to `requires_action`. The `stop_reason.event_ids` array is a good place to find IDs to confirm, but it also includes calls to custom tools (functions the application runs) that need a custom tool result.

The loop should send `user.tool_confirmation` only for calls whose `evaluated_permission` is `ask`, since the API rejects confirmations for anything else. One caveat applies to sessions with async tools: the idle event might never arrive there, so calls are answered when their tool-use events appear.